A warehouse planner asks Claude to list shipment files in the company's AWS account and gets back HTTP 502 with a reason beginning `injection failed ("<connection name>")`, with the connection's name filled in. He forwards it to the cloud team and asks why access was denied.

With Claude Tag's federated agent access, Claude's identity token is presented to an outside system in exchange for access. This error most often means that system refused the exchange: AWS refused `AssumeRoleWithWebIdentity`, Google Cloud's token exchange refused the token, or the authorization server answered the grant with an error. If the reason says that the sign-in was refused, one of these refusals is the cause.

The reason doesn't say why the exchange was refused, but the company's own logs can. The cloud team looks up the refusal where it happened and fixes the configuration it names.